**Fallback credit tokens that cannot be redeemed**

A fallback credit token (Claude beta `fallback-credit-2026-07-01`) is redeemed by a retry in one of two forms: resending the refused request, or appending the partial assistant response and continuing it. Both forms are rejected when server tools ran and the request also set an output format or forced a tool. Discard the token in that case. Retrying without it runs those server tools again and bills them again, so surface either the cost or the error to your caller.